**Q: The Data retention page for our employees' org now says "Legacy ZDR". So EFS is verified there, right? We also sell a Claude-based product, if that matters.**

No, that label answers a different question. Seeing **Legacy ZDR** in place of **Anthropic managed** under **Policy for new workspaces** tells you that Legacy zero data retention is on for your internal organization, meaning the separate organization where your staff use Claude. That check comes before EFS setup, because setting up EFS earlier stops the ZDR copy.

To verify Enterprise Frontier Safeguards (EFS, in beta), first set it up in a new workspace in the internal organization. Then open the EFS setup guide and follow its "Check your setup" steps, which are the verification procedure for an internal organization.